Forty thousand Claude API requests totalling 300 MB are few enough by count but too large by size for one asynchronous submission. A set of 120,000 short prompts has the reverse problem if it is small in bytes. The ceilings they hit, 256 MB and 100,000 requests, are the per-batch limits of the Message Batches API, which handles Messages API requests asynchronously.